Cotality's MCP server, according to Cotality's listing in the Claude marketplace, gives access to property data and analytics. The listing names real estate, mortgage, insurance, lending and appraisal as workflows the server covers, and says there are many more beyond those five. Cotality also states in the listing that the "Available intelligence continues to expand."